Does your sandbox image for a self-hosted Claude Managed Agents server run the release archive's `kubernetes/sandbox/worker.sh`? If so, the worker already starts behind its two setup scripts, and you leave the start command alone. Otherwise, you arrange that yourself, so that repository cloning and any egress gateway setup happen first. Name both scripts, `cma-with-egress` for the gateway and `cma-with-repositories` for cloning, before the `ant` command:

```bash
cma-with-egress cma-with-repositories ant beta:worker run ...
```